Groups and roles in a Claude Enterprise organization can become undefined, which means the organization has to build them again. An organization that uses role-based permissions should expect this re-creation work in one uncommon situation: when it requests to be moved from its current parent organization, the level at which groups are managed, to a different parent organization.